**Q: How many past meetings does `/pre-meeting` read by default?**

It pulls summaries for the last 1-2 meetings. The `/pre-meeting` skill in Anthropic's Claude for Financial Advisors plugin calls this default "summary-first," and it tells Claude not to dump every AI result for every meeting from the meeting-intelligence tool (for example Zocks). A full extraction fan-out, which means pulling the AI results across more of the household's meetings, counts as a deeper, slower pass. The skill has Claude ask the advisor before spending that extra latency.